The misleading-numbers tier is the first group of findings in a ranked audit of an eval, the test set used to compare Claude models, prompts or configurations. It holds seven defects: a non-deterministic judge (grader); a noise floor larger than the effect sought; a train/test split selected by score; gold (reference) answers derived from a model under comparison; reachable ground truth; "no answer" conflated with "negative"; and infrastructure errors scored as failures. They lead the ranking because each is likely to make the numbers actively misleading.